**Where a turn ends and what it includes**

The turn, in Claude Managed Agents with async tools (beta), is bounded by open scripts: it runs until no script is open, unless a stop such as the budget ends it first. One turn can therefore span several messages. Any message that the agent reads before the turn ends continues that turn, and the limits that apply to a turn keep counting across all of those messages.